Mei, a junior policy analyst, has finished the Claude Academy course "Introduction to Claude Cowork" and can delegate tasks. Her doubts are more basic. She isn't confident about how she words requests, she doesn't always know how to judge what comes back, and she sometimes suspects a job shouldn't go to AI at all.

"AI Fluency: Framework & Foundations" is the learning path that matches those doubts, and it is one that the Cowork course recommends for going deeper. It covers the foundations of working effectively with AI: prompting, evaluating output, and knowing when AI is and isn't the right tool. Those three topics line up with Mei's three concerns, which makes it the sensible path for her to take next.